**Stopping a fixed-interval `/loop` in Claude Code**

A fixed-interval loop, such as one started with `/loop 5m`, runs on a set schedule and stops when you ask Claude to cancel it:

```text
cancel the deploy check loop
```

`Esc` and `Ctrl+C` don't stop this kind of loop, and they don't stop any task you scheduled by asking Claude directly. A loop left uncancelled ends 30 days after you start it.